Adaptive thinking is the thinking mode that Claude Sonnet 5.6 applies to every Claude API request, and thinking can't be disabled on this model. A request can use it in two ways. The first is to omit the `thinking` field, which is named `Thinking` in the C# and Go SDKs. The second is to send the field with this JSON value:

```json
{"thinking": {"type": "adaptive"}}
```

Both approaches give adaptive thinking on Claude Sonnet 5.6.